The totals look backwards to an engineer testing a heat-pump troubleshooting assistant: on the Claude API, the run with shallower reasoning cost more than the deeper one. Looking closer, he sees that the two runs read very different amounts of the installer manual from the prompt cache.

His test is an effort sweep, which replays one sample at each `output_config.effort` level on a model that exposes an effort parameter. He had followed the cache precautions, with a separate session per level and all requests finished in a stable order before the next level began. When cache meters still differ materially between settings, input-side cost is not comparable across them, and a total that includes it misleads.

He therefore states the cache mismatch in his report and weights the comparison toward output-side cost, read together with each level's pass rate.